The `supplier` key under `inference.credentials` is required on a self-hosted Claude Managed Agents server whenever `inference.provider` is `gateway`, the provider value for sending model calls to a model gateway. It has no default, and its environment variable is `CMA_INFERENCE__CREDENTIALS__SUPPLIER`. The key states where the gateway's credential comes from, and it takes one of three values:

| Value | Credential |
| --- | --- |
| `env` | One long-lived key |
| `oauth_exchange` | Short-lived tokens |
| `azure` | Microsoft Entra ID tokens issued to the server's own Azure identity |

```yaml
inference:
  provider: gateway
  credentials:
    supplier: oauth_exchange
```